A company building a vulnerability-scanning product sees Claude Mythos 5.2 among Anthropic's priced models and adds it to the launch plan, assuming a listed price means anyone can use it. Claude Mythos 5.2, Claude Mythos 5.1 and Claude Mythos 5 have limited availability. They are open only to organizations verified through Anthropic's verification programs, such as the Cyber Verification Program.

To request access, an organization applies to the program that covers its use case. The launch plan therefore needs an application step and verification before the product can depend on a Mythos model. Budgeting can start earlier, since the prices are published: Claude Mythos 5.2 costs $8 per million base input tokens and $40 per million output tokens, while Mythos 5.1 and Mythos 5 cost $10 and $50.